# Code review: a Python sync job for Claude Duet transcripts

This job reads Claude Duet sessions for a Claude Enterprise organization. The Compliance API's remote session endpoints return them in beta, with `product_surface` set to `claude_duet`. Here `session` is a remote session object, `messages` is the `data` array of its transcript, and `last_seen` maps session IDs to stored timestamps.

```python
def needs_refetch(session, last_seen):
    return session["updated_at"] != last_seen.get(session["id"])

def typed_by_user(messages):
    return [
        block["text"]
        for m in messages if m["role"] == "user"
        for block in m["content"] if block["type"] == "text"
    ]
```

**`needs_refetch` misses messages.** A Claude Duet session can gain messages while `updated_at` stays the same. Fetch these transcripts again periodically:

```python
def needs_refetch(session, last_seen):
    if session["product_surface"] == "claude_duet":
        return True  # refetch on every scheduled run
    return session["updated_at"] != last_seen.get(session["id"])
```

**`typed_by_user` claims too much.** In any remote session, Anthropic's servers can insert text for Claude into a `user` message. The transcript drops part of that text and does not reliably label the remainder. Rename the function `user_role_text`.

**Add no tag stripping if the helper is reused.** Claude Tag and new projects experience transcripts can contain tags such as `<system-note>`, which holds a note for Claude. Text inside Anthropic-added tags may be partly or wholly omitted, with no field flagging it and the tags left behind. People can type identical tags, so tags do not identify the author, and `<system-note></system-note>` does not show that anything was removed. Keep the enclosed text in scans.

**Describe the output as partial.** Content missing from Claude Duet transcripts includes Claude's side of voice calls, helpline and election information banners, memory, internal tools, the inputs and results of many other tools, and Claude's earlier turns when the session was moved from another product.